**If Claude discovers tools partway through a conversation, the set of loaded tools keeps changing. Doesn't that force a new strict mode grammar each time?**

Not on Claude 5.5 and earlier models. For those models, the Claude API builds the strict mode grammar from the full list of tools, not just from the ones currently loaded into context. Tools marked `defer_loading: true`, which load only once tool search finds them, are still sent in full in the `tools` array on every request, so they are part of that list. Combining `defer_loading` with strict mode therefore doesn't make the API recompile the grammar.

Keep the model condition in mind: this behavior is specified for Claude 5.5 and earlier models, while tool search itself is available on Claude 4.5 and later.